# Design note: alerting on account changes from the Claude for Government Compliance API

**Goal.** Raise SIEM alerts when user or organization records change, using the audit events that the Claude for Government Compliance API returns.

**Event types to watch.** User events include `user.created`, `user.signed_in`, `user.role_changed`, `user.seat_tier_changed`, `user.deactivated` and `user.reactivated`. Organization events include `org.created`, `org.renamed` and `org.deactivated`. The rules select from these by the `type` field.

**Two people per alert.** The alert template keeps the actor and the affected user in separate columns, because they can be different people. When an administrator changes someone's role, the `user.role_changed` event names the administrator in the `actor` block and the person whose role changed in the top-level `user_id` and `user_email` fields. The roles themselves appear as, for example:

```json
"old": "owner",
"new": "primary_owner"
```

**Flagging tenant administrator changes.** A rule matches `by_tenant_admin: true` on `user.role_changed` and `user.seat_tier_changed`. That value means the change was one an Owner can't make, such as granting the Primary Owner role, and that it was made by a tenant administrator who isn't a Primary Owner of the organization. In all other cases the field is absent, so the rule must handle a missing field and cannot rely on finding `false`.

**One alert per event.** The collector may retry a page or poll with an overlapping `since` time, so the same event can be fetched more than once. Each event's `id` is stable and unique. Deduplicating on `id` before ingest keeps repeated fetches from creating duplicate SIEM records.